**Q: I'm new to all this. After my plugin is published in the Claude directory, will I have any idea whether people are finding it or installing it?**

You will. Once a plugin submitted through Anthropic's Claude directory submission portal is live, usage analytics report three things. They show installs, broken down by product surface and by version. They show how often the plugin's listing is viewed. They also show which searches lead to it. So you can see how many installs each version has, how many views the listing draws, and what people searched for on the way to it. These analytics apply once the plugin is live, which follows approval and your own decision to publish.